An IT support technician is preparing office laptops for a training day. He needs to know which Python packages the exercise pulls in, and on one machine the install has already failed.

The StockPilot workshop in anthropics/cwc-workshops depends on only four packages: `anthropic`, `rich`, `pyyaml` and `python-dotenv`. They are listed in `pyproject.toml`, and `uv sync` installs them from there, since the project is managed with `uv`.

```bash
uv sync
uv add <pkg>
```

The second command is how someone adds a further dependency, with the package name in place of `<pkg>`. When `uv sync` fails on package resolution, the workshop's instructions for Claude Code say to check that the user is not behind a proxy that blocks PyPI. That is the check for the technician to make on the failing laptop.